Someone setting up a background job on Claude Platform wants a service account key, and a colleague wants a key for the organization's default workspace. A third person needs an organization-scoped key, the kind that picks its workspace with a workspace ID header on each Claude API request. Whether each of the three can create the key they want is decided by the same thing: their organization role.